Why would a plugin that a colleague added in claude.ai vanish from Claude's Slack setup after a script runs? The likely cause is a script that read the list before the addition and wrote it back afterward. Whatever is absent from the request gets removed, and a request with no entries clears every plugin. This replace-everything behavior belongs to the update call for a Claude Tag Bundle, which loads plugins for Claude in Slack. The call is part of the Claude Tag API, a beta available to Claude Enterprise organizations only. Reading the list again right before updating reduces the risk.